**If-then rules for the federation setup of an MCP tunnel Helm install**

These rules cover Anthropic's Helm chart for MCP tunnels on Claude Platform with programmatic access, in which the chart's setup component authenticates through Workload Identity Federation (WIF).

**If your organization has no access yet,** request it at claude.com/form/mcp-tunnels, because the feature is a research preview. Claude Enterprise users have separate MCP tunnel documentation.

**If you are starting the install,** register the cluster's OIDC issuer and create a federation rule before anything else. The setup component exchanges the cluster's projected ServiceAccount token through this rule. Record the result in `values.yaml`:

```yaml
api:
  wif:
    federationRuleId: "fdrl_..."
    organizationId: "00000000-0000-0000-0000-000000000000"
```

**If both the release and the namespace are named `mcp-tunnel`,** give the rule Subject `system:serviceaccount:mcp-tunnel:mcp-tunnel-setup`, Audience `api.anthropic.com` and Scope `workspace:manage_tunnels`.

**If the release has another name,** do not guess the subject. Helm's `fullname` convention determines the setup ServiceAccount's name, so run `helm template <release> ... | grep -A2 'kind: ServiceAccount'` and confirm it before creating the rule.

**If you are wondering about the certificate-renewal CronJob,** leave it out of the rule. The daily job has its own ServiceAccount, also named from `fullname`. It renews the server certificate locally as needed, relies on Kubernetes RBAC granted by the chart, and makes no Tunnels API calls.

**If the tunnel is outside the organization's default workspace,** do two things. Add the rule's service account to that workspace, since the Tunnels API bases authorization on that account's workspace memberships. Then set `api.wif.workspaceId` to the workspace's `wrkspc_...` ID.